**Q: Is it true that at Capitec, Claude looks at code before a senior engineer does and rejects a lot of it?**

Yes. Anthropic's case study reports that Capitec screens every code commit with Claude before a senior engineer sees it. Claude sends back at least half of those commits for missing the South African bank's quality bar. The screening comes ahead of human review, so Claude's check is the first step and a person's review follows. The case study ties the practice to a change in pace: commit and pull request volume at Capitec has grown roughly tenfold.